`ES256` is currently the algorithm of the issuer keys that sign Claude Managed Agents workload authorization grants, the short-lived agent JWTs in beta and available by request. To verify a grant, find the issuer's key identified by the `kid` header and check the signature with it. The grant's `alg` must equal the `alg` of that key. Never accept `none` or an HMAC algorithm.